**Q: My understanding is that "unfix parameters" in Anthropic's problem inversion guide is the last resort for when a project is about to die. Have I got that right?**

No. In the Problem Inversion Strategies reference of Anthropic's Bio-Research plugin, Strategy 1 is called "Unfix Parameters (In Crisis Mode)", but its stated use is run-of-the-mill issues in project execution. Existential threats are handled by Strategy 2, comparable goal substitution. Strategy 1 takes the technique covered in Skill 4 of the scientific-problem-selection skill and applies it in a crisis: you let a "sacred" fixed parameter float. For each fixed parameter in your project, you ask what would happen if it floated, what alternatives exist, and which of them would be easier, faster or more informative.